Yuki builds mods for Claude Code, extensions that register plugin hooks. She had two puzzles while debugging: long text from her hooks was sometimes refused or vanished with no trace, and when a colleague's mod denied a child process she had launched, she needed to know whether it had already run.

Claude Code 2.1.290 changed both behaviors. In plugin hooks, long text is now clipped and logged instead of being refused or dropped silently, so Yuki gets a shortened version and a log record.

The second change concerns `$.process.spawn`. When another mod denies the call after the child ran, the rejection now says that the call ran and a plugin withheld its result. From that wording Yuki knows the process did execute even though her mod received no result.